**Q: I keep seeing "Amazon Bedrock" mentioned next to Anthropic. What is it, exactly? Is it another AI model?**

No, Amazon Bedrock is a service rather than a model. It is fully managed, and it gives you a choice of high-performing foundation models, often abbreviated FMs, from leading AI companies. Anthropic is one of those companies, which is why the two names show up together. All of these foundation models are offered through a single API, so the selection from the different AI companies is reachable through one interface. Anthropic's Claude models are among the ones you can use there.